A skill scan in Claude Desktop on third-party (3P) is a model request that checks a user-added skill or plugin for malicious content. The app sends the text of the skill's or plugin's files to a Claude model on the organization's own inference provider, authenticated with the same credential that the user's sessions use. The organization pays its inference provider for each scan, and the tokens a scan consumes count toward the user's token limit.